**Annotated listing: a small C# tool that fetches one file from the Claude API**

The program below uses the Anthropic C# SDK (NuGet package `Anthropic`) to copy a file from the Claude API to a local path. The numbered comments match the notes that follow.

```csharp
using System.IO;
using Anthropic;
using Anthropic.Models.Files;   // 1

AnthropicClient client = new();

FileDownloadParams parameters = new() { FileID = "file_011CNha8iCJcU1wXNR6q4V8w" };   // 2
var path = "/home/user/documents/report.pdf";

using var response = await client.Files.Download(parameters);   // 3
using var contentStream = await response.ReadAsStream();        // 4
using var fileStream = File.Open(path, FileMode.Create);        // 5
await contentStream.CopyToAsync(fileStream);                    // 6
```

1. This import brings in `FileDownloadParams`, the class that describes a download request.
2. `FileID` says which file to fetch. Building a `Params` object and handing it to the matching client method is how the SDK sends requests in general. A message request follows the same pattern: `client.Messages.Create` is given a `MessageCreateParams`.
3. The return type is where a download departs from the usual pattern. Normally the SDK deserializes the reply into a C# class, which is why `client.Messages.Create` gives back `Task<Message>`. `client.Files.Download` is a binary-response method instead. Such methods serve content that shouldn't necessarily be parsed, non-JSON data for example, and what they return is an `HttpResponse`.
4. Awaiting `ReadAsStream()` on that `HttpResponse` produces a stream holding the content.
5. `File.Open` with `FileMode.Create`, both from `System.IO`, opens the destination on disk.
6. `CopyToAsync` moves the content into the destination. A file is only one possible target, because the call accepts any other .NET `Stream` in place of `fileStream`.